Results from a solar installer's Facebook and Instagram ads have been sliding for a month. Devin, the freelance consultant who looks after the account, suspects that people are tired of the same images and that some of the money is going nowhere.

In Claude, the Meta Ads by Markifact plugin has a component named meta-ads that covers this kind of review. It is for working with Meta Ads, meaning Facebook and Instagram ads, through Markifact. The Claude marketplace listing names its uses as Meta Ads reports, account audits, creative fatigue and wasted spend reviews, audiences, lead forms, and changes to campaigns. Devin's two suspicions match the creative fatigue review and the wasted spend review, and an account audit addresses the account itself. If he then decides to alter a campaign, the listing says that every change waits for the user's approval.